Recipe costs at a bakery chain are worked out by an agent from uploaded spreadsheets. The developer wants one approval rule across its standard tools, and has been telling it in the prompt not to look things up online.

Claude Managed Agents (beta) sets both in the agent toolset. In the PHP SDK (1.0.0 or later), `defaultConfig:` holds the toolset's default, and `configs:` lists settings for individual tools:

```php
use Anthropic\Beta\Agents\BetaManagedAgentsAgentToolset20260401Params;
use Anthropic\Beta\Agents\BetaManagedAgentsAgentToolsetDefaultConfigParams;
use Anthropic\Beta\Agents\BetaManagedAgentsAutoPolicy;
use Anthropic\Beta\Agents\BetaManagedAgentsWebFetchToolConfigParams;
use Anthropic\Beta\Agents\BetaManagedAgentsWebSearchToolConfigParams;

$toolset = BetaManagedAgentsAgentToolset20260401Params::with(
    defaultConfig: BetaManagedAgentsAgentToolsetDefaultConfigParams::with(
        permissionPolicy: BetaManagedAgentsAutoPolicy::with(),
    ),
    configs: [
        BetaManagedAgentsWebFetchToolConfigParams::with(enabled: false),
        BetaManagedAgentsWebSearchToolConfigParams::with(enabled: false),
    ],
);
```

`$toolset` goes in the `tools:` array of `$client->beta->agents->create()`. Under the `auto` permission policy a tool call can pause for approval, so the application must be ready to answer it. The two `enabled: false` entries switch off `web_fetch` and `web_search`, which should be enabled only when the job needs the web.